**Q: What does the claude-for-legal law-student plugin keep track of for me, and where does my setup go?**

Anthropic's `law-student` plugin, in the anthropics/claude-for-legal GitHub repository, maintains five things: your profile (classes, exam dates, weak areas, learning style), a study plan, per-subject outlines, flashcard buckets and a practice-exam log.

Setup happens through the `cold-start-interview` skill. It learns your study style, subjects and exam schedule, then writes them into a plain-text file that the plugin reads from every time. None of those answers are permanent, since everything can be changed later. The stated aim is that, once setup is done, commands for outlines, case briefs, cold-call prep, exam forecasts and bar prep follow the way you study rather than a generic template.